**Q: Our old projects are in the standalone Claude Design. Can we keep working there?**

No. The standalone version of Claude Design closed on December 14, 2026. Use the Artifacts page in Claude to move or download projects that haven't moved.

Two warnings apply. With the HIPAA-ready configuration, moved projects and design systems aren't covered under an organization's Business Associate Agreement (BAA), so protected health information (PHI) must be kept out of them.

The second concerns data retention. If your organization has a retention period that covers artifacts, a project or design system that moves to Claude can be permanently deleted if nobody opens it for that period. The same holds for anything that has already moved.